A shortcut crept into the onboarding code of an event-planning assistant: send a customer's first request, and if no error comes back, flag that customer as approved. The developer reasons that anyone unapproved would be turned away.

That test is unreliable on Claude Platform. In a workspace with Enterprise Frontier Safeguards (EFS) on, Anthropic can refuse a request with a 400 approval error such as `storage_not_approved`, but some requests from unapproved user profiles might not be refused. A request that goes through therefore doesn't prove approval, and these errors shouldn't be used to find unapproved user profiles.

EFS still applies to the requests that get through, and the workspace's bucket holds their safety data. The customer's EFS status is a separate value, `programs.efs` on the user profile (`Programs.Efs` in C# and Go).